A newsroom editor reads the benchmark notes for a headline-checking skill and wants a way to tell a useful note from a weak one. A line such as "some tests were unstable" would give her nothing to look up.

The analyzer agent in the skill-creator plugin sets three requirements for every benchmark note. It must state a specific observation, be grounded in the data and not in speculation, and help the user understand something the aggregate metrics don't show. The accompanying guidelines add that the analyzer should report what it observes, be specific about which evals, expectations or runs it is referring to, and provide context that helps interpret the numbers.

A sample note that meets the bar is "All 3 without-skill runs for eval 1 produced empty output". It names the configuration, the number of runs, the eval and the observed result.